The growth lead at a language-learning app has a meeting in an hour. He needs to check a signup chart, an onboarding experiment and a feature flag, all kept in Amplitude, and he wonders whether an AI assistant can reach all three kinds of item.

According to its listing in the Claude marketplace, the Amplitude MCP server covers them. This server is the piece that integrates AI assistants with a user's product data. The listing says it lets users search, analyze and query five kinds of things directly from their AI interface: charts, dashboards, experiments, feature flags and metrics. His chart, experiment and flag are all on that list.

He gets access by going to the Amplitude connector's page on claude.com and choosing "Add to Claude".